Every request in Aiko's legal-research tool runs on identical settings, whether the user asks a quick lookup question or a hard comparative one. She wonders which request-level dials could make responses arrive sooner.

The Claude Cookbook notebook "Latency Optimization on the Claude API" groups these dials under one lever: model, effort, and thinking. Fast mode speeds up output. In the notebook's code it runs on Opus 5.5 only, uses the beta `fast-mode-2026-02-01`, and multiplies every token rate by 2 at October 16, 2026 list prices. Effort can be tuned per request or per turn, so Aiko need not use one level for every question. She can also choose a different model and decide whether it thinks. The notebook measures such changes against an accuracy bar, which tells her whether a faster setting still does the work.